**Q: What does our lab need to line up, in hardware and people, before trying Binder Gauntlet?**

The guide for Anthropic's `binder-gauntlet` skill, which designs and checks de novo miniprotein binders in Claude Code, names two practical needs beyond scientific expertise. The first is GPU compute that you control. One GPU machine is enough for the first run, and when you want to scale out you can use a Kubernetes namespace or a Slurm partition with GPUs. The second is a person who can install the tools, specifically open-source structure-prediction and design tools, either on the machine itself or in a container image.